**Q: My VM has a huge display. Can I just send Claude the raw captures, and what do its click positions refer to?**

Only if the captures already fit the model's image limits. With the computer toolset (`computer_toolset_20260801`) on the Claude API, screenshots have to be within those limits when your application returns them, so an oversized capture needs scaling down first.

Click positions are expressed in the pixel space of the full screenshots you return. If you shrink a capture before sending it, the coordinates describe the shrunken image, and your executor has to map them back to the real display. A `zoom` call doesn't change the reference frame: coordinates that follow it still refer to the full screenshot, not to the zoomed image.